# How to grant permissions to register and attach a CMEK on Claude Platform on AWS

A customer-managed encryption key (CMEK) on Claude Platform on AWS is an AWS KMS key that your organization registers and then attaches to a workspace. Registering and attaching need different IAM permissions.

**1. Allow registration management.** Five actions in the `aws-external-anthropic` namespace control registrations, which record the KMS key ARNs your organization has registered. They are account-scoped, so set `Resource` to `"*"`; a workspace ARN does nothing here.

```json
{
  "Effect": "Allow",
  "Action": [
    "aws-external-anthropic:RegisterKey",
    "aws-external-anthropic:GetKey",
    "aws-external-anthropic:ListKeys",
    "aws-external-anthropic:UpdateKey",
    "aws-external-anthropic:DisableKey"
  ],
  "Resource": "*"
}
```

**2. Register the key.** `RegisterKey` permits `POST /v1/organizations/external_keys`. It adds a record and does not create a key in AWS KMS.

**3. Check or edit the registration.** `ListKeys` covers `GET /v1/organizations/external_keys`. For a single entry, `GetKey` covers `GET /v1/organizations/external_keys/{id}` and `UpdateKey` covers `POST` on that path. Supply the KMS key ARN, URL-encoded, as `{id}`.

**4. Authorize the attachment.** None of the five key actions attaches a key. Attachment counts as a workspace operation, so the principal needs `CreateWorkspace` or `UpdateWorkspace`. That principal must also hold `kms:DescribeKey`, `kms:Encrypt`, and `kms:Decrypt` on the key.

**5. Remove a registration you no longer need.** `DisableKey` permits `DELETE /v1/organizations/external_keys/{id}`. The request is rejected as long as any workspace uses the key. When it succeeds, only the registration goes away, and the key in AWS KMS is neither changed nor disabled.